**Q: My Zoom video feature in Unity is broken and I don't know where to begin. What should I look at first?**

Start by confirming which Zoom integration surface you are working with. That is the first check in the Video SDK Unity 5-Minute Preflight Runbook, which ships in the partner-built Zoom plugin in Anthropic's knowledge-work-plugins repository. Confirm that the project is a Video SDK custom session flow for Unity and not a Meeting SDK integration. Next, verify that the UI and state are driven by session events rather than by meeting semantics. The runbook also notes that wrapper platforms require JS/native bridge synchronization checks, meaning checks that the JavaScript side and the native side stay in sync.